**SEP-1730's example SDK ratings**

SEP-1730, the Model Context Protocol (MCP) SDK tiering proposal created 2025-10-29, illustrated its requirements matrix with three sample SDKs. SDK A had 85% on conformance tests, GitHub support stats of 10 days and good documentation, and came out as Tier 2. SDK B had 60%, 100 days and minimal documentation, which placed it in Tier 3. SDK C had 100%, 5 days and good documentation, earning Tier 1. In this scheme Tier 1 means fully supported, Tier 2 means committed to becoming fully supported, and Tier 3 means experimental.